**Checking connection health in stateless MCP**

Whether a Model Context Protocol connection is still healthy is a question for the transport in the design of SEP-2575 (created 2025-06-18). HTTP keep-alives, comments on a Server-Sent Events stream and the status of a STDIO process all serve that purpose. A client also learns that a server is live from any ordinary RPC call. Servers, for their part, are no longer able to start requests on their own. With both uses covered or ruled out, the proposal deletes the `ping` method from client to server and from server to client. Consult the current specification for changes made after finalization.